# Troubleshooting: thread usage and cost figures in Managed Agents

These entries concern the `usage` and `stats` objects on a session thread, an execution thread within a session, in the Claude API's beta Managed Agents endpoints.

**The threads' costs do not add up to the session's cost.** This is expected. A thread's `usage.list_cost` is its cumulative cost across all turns at public list rates. Every figure is rounded to the nearest cent on its own, and the session's `usage.list_cost` also includes session runtime. Treat the session figure as authoritative, since a budget is enforced against it and not against a sum of threads.

**`usage` is null.** The thread has not yet made its first transition to idle. After that transition, the object reports cumulative usage.

**`usage` is present but `list_cost` or `server_tool_use` is missing.** `list_cost` is absent until cost tracking is available for the thread, and `server_tool_use` is absent until server-tool tracking is. The other optional members are `input_tokens`, `output_tokens`, `cache_read_input_tokens`, `cache_creation` (split by cache TTL) and `active_seconds`.

**`stats` is null.** Timing statistics have a different trigger from usage: they appear with the thread's first status transition.

**`active_seconds` shows up twice.** The value in `usage` equals `stats.active_seconds`, the cumulative running time with idle time excluded. It is repeated so that `usage` holds every quantity on which the thread's cost is priced.

**`duration_seconds` has stopped growing.** It measures elapsed time since creation, and for an archived thread it is frozen at the final update.

**`startup_seconds` is zero.** Child threads start immediately, so their time to begin running is zero.